"Does it matter who manages it?" asks the developer of an astronomy club's observation-log summarizer. The app is headed for Google Cloud, where Claude Models come in an Anthropic managed offering and a Google managed offering. Its one firm requirement is knowing how big a season of logs is before sending them.

For this requirement the choice makes no difference. Token counting, which returns an estimate of a message's input tokens ahead of the request, has identical support on Claude Models on Google Cloud (Anthropic managed) and Claude Models on Google Cloud (Google managed): it is available for the Messages API on all models. The developer can pick between the two on other grounds.

On either offering, the count follows the tokenizer of the `model` passed, so the logs should be counted with the model that will summarize them.